contenta-video is a component of the VideoRecompress Studio plugin in the Claude marketplace. Its description says it is for use when a user asks to shrink videos, to convert them to H.265/HEVC, AV1 or VP9, or to prepare videos for WhatsApp. It handles these requests by compressing and re-encoding files with the VideoRecompress Studio CLI, `videorecompress`.